**Container reuse, shown with `/tmp/number.txt`**

Container reuse lets the Claude API's code execution tool keep created files from one request to the next. In this Python example, the first call omits `container` and gets a new one, where a random number is saved. The second passes that container's ID and sends only a new user message. Reuse is possible until the container expires, 30 days after creation.

```python
client = anthropic.Anthropic()
tools = [{"type": "code_execution_20250825", "name": "code_execution"}]

response1 = client.messages.create(
    model="claude-opus-5-6",
    max_tokens=4096,
    messages=[{"role": "user", "content": "Write a file with a random number and save it to '/tmp/number.txt'"}],
    tools=tools,
)

response2 = client.messages.create(
    container=response1.container.id,
    model="claude-opus-5-6",
    max_tokens=4096,
    messages=[{"role": "user", "content": "Read the number from '/tmp/number.txt' and calculate its square"}],
    tools=tools,
)
```